**Incident review: a spreadsheet collected one revision too early (Claude Managed Agents)**

*Background.* A nightly job used Claude Managed Agents (beta) to build a sales forecast workbook. It opened a session, sent a `user.define_outcome` event holding a description and a rubric, and left `max_iterations` at its default of 3. A separate grader scored each iteration and reported its verdict in the `result` field of a `span.outcome_evaluation_end` event.

*What went wrong.* One morning the emailed workbook differed from the file later found among the session's outputs. The job's rule was to fetch the deliverable as soon as any `result` other than `needs_revision` appeared, and that night's verdict was `max_iterations_reached`.

*Cause.* That verdict ends grading, but it does not necessarily end the agent's work. No more grader cycles follow, yet the agent may carry out one last revision before the session turns `idle`. The job had copied the workbook ahead of that revision.

*Fix.* The job now fetches deliverables only once the session is `idle`, and it handles each of the five possible values of `result` by name:

- `needs_revision`: do nothing, because the agent begins a further iteration.
- `satisfied`: the outcome is finished and the session goes `idle`; collect the workbook.
- `max_iterations_reached`: wait for `idle`, collect, and label the workbook as not confirmed by the grader, since any final revision goes unscored.
- `failed`: the session goes `idle`; alert whoever owns the rubric. This verdict says that the rubric and the task are fundamentally mismatched, as when the `description` asks for one thing and the `rubric` requires the opposite.
- `interrupted`: a `user.interrupt` arrived while the outcome was active; send nothing.